**Q: The customer finally answered our questions. I assume rfq-to-quote just jumps back to the bid/no-bid scoring where it paused?**

It re-enters earlier than that. In the `rfq-to-quote` skill of Anthropic's Claude for Manufacturing plugin, an answer counts as new source material and comes in at step 2 (extraction), not step 5 (the bid/no-bid score). It is extracted with its own source reference, the gaps register shrinks, and step 5 then re-scores. The answer revises the existing inquiry and never opens a new one. Each answer is matched to its question by the numbers in the saved `open_questions`. If the inquiry came from the Open work page, the reply's first line says so, as in *"Picking up EH-RFQ-0912 from your Open work page, paused at step 5."*